The modernization maturity model in Anthropic's Code Modernization Playbook describes four distinct levels through which organizations typically progress. Each level builds on the previous one and adds capabilities for more sophisticated approaches. According to the playbook, understanding the levels helps an organization assess its current state and chart a path toward more effective modernization practices. In the example model it provides, the four levels are named Ad hoc, Planned, Systematic and Optimized.